**Design note: state to carry across a compaction boundary**

Our agent calls the Claude Messages API and uses on-demand compaction (beta, header `compact-2026-09-04`). A compaction request returns a signed `compaction` block that goes first in `messages` in place of the summarized messages. This note records what the agent must track outside that block.

*Attachments.* Images, documents, `container_upload` blocks and fetched URLs within the summarized messages disappear when the block takes over. The agent keeps a list of these items and restates or re-uploads whichever ones a later turn needs.

*Mid-conversation instructions.* A `role: "system"` message in the summarized range is folded into the summary, and its text stops acting as an instruction. The agent stores active instructions separately.

*Effort.* A per-message effort level set by such a message is dropped too. Turns fall back to top-level `output_config.effort`, or to the model's default when that is unset, until a later message sets a level.

*Reinstating.* For any instruction or effort level that still matters, the agent sends a fresh `role: "system"` message directly after the next new `user` turn and keeps it in the history from that point.

*Caching.* We put `cache_control` on the block, which sets a prompt cache breakpoint after the summary.

*Later options.* Compaction that keeps recent turns would preserve the last turns verbatim, and compaction in the background would let work proceed during summarization. We can adopt one or both. If the agent sends thinking blocks back, either choice brings in the preserved-thinking rules for compaction.